StreamThreadEvents has a REST path and an SDK name that do not mirror each other. In Claude Managed Agents (beta), it streams one session thread (a subagent's event stream in a multiagent session) over SSE. The Python and TypeScript method, `client.beta.sessions.threads.events.stream`, includes the word `events`, yet the URL goes straight from the thread ID to `/stream`. The session-level stream does include `events` in its path.

```http
# one thread
GET /v1/sessions/{session_id}/threads/{thread_id}/stream

# session level
GET /v1/sessions/{session_id}/events/stream
```